**Decision Guide: Where Does an MCP Contribution Topic Belong?**

Contributors to the Model Context Protocol (MCP) have three primary channels under SEP-994, the process document created on 2025-07-17 that defines the community's communication framework. The questions below sort a topic into the right place.

**Is the matter security-sensitive?** It follows a separate process, which the project defines in SECURITY.md.

**Is it a concrete, actionable item?** Open a GitHub Issue. Issues hold:

- bug reports with reproducible steps
- documentation improvements
- CI/CD and infrastructure problems
- release tasks and milestone tracking

**Does it need structured, long-form discussion?** Start a thread in GitHub Discussions, which is the home for:

- project roadmap planning
- announcements and release communications
- community polls and consensus-building
- feature requests that come with context and rationale

**Is it a real-time or ad-hoc exchange with other contributors?** Use Discord.

**Is it a general support question about MCP?** The Discord server is the wrong place for it. The server is designed for MCP contributors and is not intended for general MCP support.

Feature requests show up under two channels. SEP-994 names them among the uses of GitHub Issues, next to actionable tasks and bug reports, and it also lists feature requests with context and rationale under GitHub Discussions. The purposes of the two channels help with the choice: Issues are for actionable items, while Discussions are for structured, longer-form conversation.